Grading, rubrics, assessment feedback, quizzes and standards lookups are teacher requests that Claude is meant to answer directly, without loading the lesson-planning skill. Differentiating an existing lesson goes to `k12-lesson-differentiation` instead, and passage rewrites are excluded too. These limits appear in the description of `k12-lesson-plan-creation`, a skill in Anthropic's anthropics/k12-teacher-skills repository that builds lessons from scratch.